# Worked example: a personal plugin that Claude Code skips at work

Priya keeps a plugin at `~/.claude/skills/release-kit/`. It has a `.claude-plugin/plugin.json` manifest and two agents, and it declares no MCP servers. On her work laptop, Claude Code doesn't load it.

**Step 1: look for managed settings.** In a session she runs `/status`. The `Setting sources` line lists `Enterprise managed settings`, which means her organization manages Claude Code and could be blocking plugins saved in skills directories.

**Step 2: ask about three settings.** She asks her administrator whether any of these applies to her:

- `strictPluginOnlyCustomization`, set to `true` or to an array of customization kinds to lock
- a `strictKnownMarketplaces` allowlist that has no `{ "source": "skills-dir" }` entry
- a `blockedMarketplaces` list that does contain `{ "source": "skills-dir" }`

Any one of them makes Claude Code skip plugin folders in `~/.claude/skills/` and in a project's `.claude/skills/`.

**Step 3: interpret the answer.** The administrator confirms that `strictPluginOnlyCustomization` locks `mcp`. Priya's plugin has no MCP servers, but that doesn't exempt it. Once a single kind is locked, the whole skills-directory plugin is skipped regardless of its components.

**Step 4: load it for today.** She starts Claude Code from her shell and passes the folder's path:

```bash
claude --plugin-dir ~/.claude/skills/release-kit
```

The plugin loads for this session only. The command would not have worked if her administrator had also turned off `--plugin-dir`.

**Step 5: make it last.** For regular use, she adds `release-kit` to a marketplace that her organization allows and installs it from that marketplace, which loads the whole plugin.